**On AWS I could point an IAM policy at a single Claude workspace. I assume Google Cloud lets me do the same for my Skills?**

It doesn't work that way there. On Claude Models on Google Cloud (Anthropic managed), an IAM role applies to every workspace in the Google Cloud project. Workspaces within one project don't limit who can read, use or manage their resources, and custom Agent Skills (the Skill bundles that you upload) are among those resources.

So someone holding a role in the project has it for all of that project's workspaces, however you divide the Skills among them. Claude Platform on AWS differs, since an IAM policy there can name a workspace to grant or deny access. Review the Google Cloud access model before counting on workspaces to separate tenants.